The `requirements.txt` file of the clinical-trial-forecast skill, a Claude Science skill in the anthropics/life-sciences repository, is where its README points for three optional Python packages. matplotlib is used for figures, markdown is used for the HTML report, and pyarrow is used for Parquet input to `scripts/add_data.py`. They are separate from numpy, scipy and pandas, which the skill's model step needs.